**The resolved-scope printout**

The resolved scope is what an eval runner has actually settled on running, expressed as case count × reps × model × estimated cost. In the `/claude-api hillclimb` loop for Claude-powered apps, the runner prints it before a round's full pass so that it can be compared with the plan the user approved. If a dry run resolves a different case count than the plan, that is a stop and not a warning.